The `browser` tool of the computer-use-best-practices quickstart (anthropics/claude-quickstarts) needs a headless Chromium, a one-time download of about 150 MB:

```bash
python -m playwright install chromium
```

The README describes setup with `uv` as faster:

```bash
uv sync
uv run playwright install chromium
```

With uv installed, any of the plain `python ...` commands in the README can be prefixed with `uv run` instead of activating the virtual environment.